# Flexible and Strict Inputs in TestDino's Manual-Run Tools

TestDino's manual-run tools manage manual test execution runs and the cases inside them. The testdino-manual-runs skill, found in the TestDino plugin in the anthropics/claude-plugins-community repository, spells out what several of their inputs accept. Comparing them shows that the identifiers allow more than one kind of value, while two payload fields have a fixed type.

| Input | What it accepts |
|---|---|
| `runId` | An internal ID, or a counter-style ID like `RUN-12` |
| `rtcRef` | The run test case row ID, a case key like `TC-156`, or the underlying test case ID |
| `updates.assigneeUserId` | A user ID or an email address |
| `tags` (create and update payloads) | A JSON array |
| `linkedIssues` (create and update payloads) | A JSON array |

**The flexible inputs.** A run can be named in two ways, so a user who says "RUN-12" has supplied a valid `runId` without knowing the internal ID. A case can be named in three ways, which makes `rtcRef` the most permissive of the group: the row ID within the run, the case key and the underlying test case ID all qualify. The assignee field is looser than its name suggests, because `updates.assigneeUserId` takes an email address such as alice@example.com just as it takes a user ID.

**The strict inputs.** No alternative form is offered for `tags` and `linkedIssues`. Whenever either one appears in a create or update payload, it must be sent as a JSON array.